**Leaving a poisoned draft nothing to reach**

If a draft plan were poisoned, the agent critiquing it should have no tool available. The critique should also rest only on the draft, and the UI rail should stay free of curl calls from a second agent. A deny-by-default toolset, reinforced by the prompt, serves all three goals:

```
default_config: {enabled: false}
```

This setting keeps the reviewer agent tool-free in the road trip planner, the Claude Managed Agents quickstart in anthropics/claude-quickstarts.